Before a CSV flattened from ASM JSON goes into a LIMS (laboratory information management system) such as Benchling, STARLIMS or LabWare, four questions apply. Do the column names line up with the LIMS schema's field names? Are timestamps in ISO 8601 format? Does each sample ID correspond to an existing LIMS sample identifier? Does the LIMS want units in their own columns or embedded in values? These checks come from the flattening guide of the instrument-data-to-allotrope skill, which is part of the bio-research plugin in anthropics/knowledge-work-plugins.